**Q: Checking my understanding of the speed-to-lead skill in Anthropic's Small Business plugin: a good-fit inquiry with no rush just gets a reply and a booking, right?**

Yes. The skill calls that bucket Qualified, one of the four categories it uses to sort inbound inquiries (the others are Hot, Unclear and Out of scope). A Qualified inquiry fits the owner's profile and carries no time pressure, and the action attached to it is "reply and book." The skill describes Qualified as the default for most good inquiries. Urgency is what separates it from Hot: an inquiry that fits the profile and also shows urgency is routed to a human now.